**"Generalize from feedback" when improving an Agent Skill**

"Generalize from feedback" is one of the guidelines to include when prompting an LLM to propose changes to an Agent Skill based on eval results. It says fixes should address underlying issues broadly rather than add narrow patches for specific examples. The reason is scope: the skill will be used across many different prompts, and the test cases that produced the failed checks and reviewer comments are only some of them.